**Comparison: Ways to Reach a Contact with the BoldTrail Plugin for Claude**

"Take action with BoldTrail" is the tagline of the BoldTrail plugin in the Claude marketplace. The plugin ties Claude to a user's BoldTrail account so that the database can be worked in plain language, and it offers several routes for following up with a contact.

| Route | What happens | Related listed tools |
|---|---|---|
| Phone call | BoldTrail connects the call or returns the number, depending on the user's call settings | `bridgeCallToContact` |
| Email | Sent immediately, pending the user's review and approval | `sendEmailToContact` |
| Smart Campaign | The plugin finds Smart Campaigns and assigns one to the contact | `listCampaigns`, `assignCampaignToContact` |

The phone route has two possible outcomes. The choice between a connected call and a returned number comes from the call settings, so two users with different settings can get different results from the same request.

Email reaches the contact right after approval, and texts work the same way. Neither can currently be scheduled.

A Smart Campaign involves two steps: finding the available campaigns, then assigning one of them to the contact.

Finding the right person comes before any of these routes. The listed tools for contact records include `getContacts`, `getFullContactDetailsById` and `getContactActivityStream`, along with `createContact` and `addNoteToContact`. The plugin can also work with ponds, which are shared lead pools, as well as with offices and office members.